Claude for Google Workspace, the beta sidebar for Google Docs, Sheets, and Slides, does not have to change a file to be useful. It answers questions about the open document, spreadsheet, or deck, such as "What changed between the Q2 and Q3 tabs?" or "Which slides mention pricing?", and its answers cite where they came from. Connectors that the organization has already set up in Claude are also usable from within the sidebar.